**Q: Can I manage `anthropic_beta_tunnel` with my regular API key?**

No. For MCP tunnels, which let Anthropic reach MCP servers in a private network, the API refuses API keys, and it also refuses logins made with `ant auth login`. When the Anthropic Terraform provider manages an `anthropic_beta_tunnel`, it needs a workload identity federation token, and that token must carry one of two scopes: `workspace:manage_tunnels` or `org:admin`.

The token also determines ownership. A tunnel belongs to the workspace of the token that is used, so use a token from the workspace where you want the tunnel to live.